The term "Security posture events" refers to the Activity Feed activities that log changes to an organization's attestations on the Security posture page. An attestation is the value, such as Completed or Accepted risk, that the organization saves for a security control. The Activity Feed is reached through Anthropic's Compliance API, which has to be enabled. These events can be ingested into a security information and event management (SIEM) system. They are not a complete history, because the feed leaves some changes unrecorded.